**Telling which project folders count**

Marcus, a release engineer at a retail chain, has a dozen repositories left by a colleague who changed teams. He plans to ask Claude for edits with the ServiceNow SDK plugin, which creates, edits, and deploys ServiceNow applications with the Fluent SDK. First he needs a quick way to see which folders the plugin treats as its kind of project.

The plugin's now-sdk skill gives the test in its description: a fluent application is "identified by a now.config.json at the project root". Marcus looks in the top-level folder of each repository for this file:

```
now.config.json
```

Location is part of the rule, since the description specifies the project root. The check matters because the skill's description says to use it when a user prompts for edits within a fluent application, so repositories with that file at the root meet the condition.